To give a Claude Managed Agents (beta) environment limited network access while still naming the hosts its agent depends on, a Rust program builds a network value and hands it to the cloud configuration. Needed hosts go in `.allowed_hosts([...])` on that value. In the Anthropic Rust SDK, the type to construct is `BetaLimitedNetworkParams`, found in `anthropic::types::beta::environments`.

```rust
let network = BetaLimitedNetworkParams::new();
let config = BetaCloudConfigParams::new().networking(network);
```